**Ticket priority should be one of three words**

*I'm sorting support tickets with Claude and the Ruby SDK. My structured outputs model types `priority` as a `String`, and I list the allowed words in the prompt. Can the class hold that list?*

It can. `Anthropic::EnumOf` declares an enum field, meaning a field whose value is constrained to the values that you list. Write them as symbols inside the brackets, following the pattern `Anthropic::EnumOf[:a, :b]`, and use the result as the field's type:

```ruby
class Ticket < Anthropic::BaseModel
  required :summary, String
  required :priority, Anthropic::EnumOf[:low, :normal, :urgent]
end
```

Now the schema limits `priority` to `low`, `normal` and `urgent`, whereas `String` placed no such limit on it. The `summary` field remains free text. Pass the class as `output_config: { format: Ticket }` when you call `client.messages.create`.